**Should I switch on every member of Claude's browser toolset, just in case? And can calls include extra fields?**

Don't enable everything. `browser_toolset_20260801` declares 31 member tools, and four stay disabled until you enable them: `javascript_exec`, `file_upload`, `read_console`, and `read_network`. Leave `javascript_exec` and `file_upload` off unless you need them.

A call's `input` is exactly the parameters listed for that member. Where `tab_id` is optional and omitted, the active tab is the target, as in this call:

```json
{
  "type": "tool_use",
  "id": "toolu_01FkP8rTz6uYh2mNq4LsXw7v",
  "name": "key",
  "toolset_name": "browser",
  "input": { "text": "Enter" }
}
```